A furniture-design software vendor hardened its rendering-assistant agent on the Claude API and now plans copies on two cloud platforms. The developer intends to paste the same security checklist into both projects.

Claude Managed Agents is in beta on each of these platforms, and the checklist does not transfer unchanged. On Amazon Bedrock, some of the security settings are not available or have other defaults, so check what differs there first. AWS describes what you secure on Bedrock in [Security and IAM roles for Claude Managed Agents](https://docs.aws.amazon.com/bedrock/latest/userguide/claude-managed-agents-bedrock-security.html).

With Claude Models on Google Cloud (Anthropic managed), the open question is access control. Learn how access through Google Cloud IAM works before relying on workspaces to limit access, particularly if the original design depended on keeping a credential to one workspace.